**Q: Our cost screen ruled out the frontier Claude tier before we ran any evals. If that call was wrong, would the search ever notice?**

Only through one route, the extension trigger. The frontier tier's low-effort cell sits above the model × effort grid as an on-fail extension. You probe it before stopping when two conditions hold: the top row's low-effort cell failed the quality floor, and that row's passing cells price near the extension tier. Project the extension's cost with a token profile matched to low effort, since a profile from a different effort overstates it. This probe is the walk's single upward move, and no other step can recover a tier that the cost-plausibility screen excluded by mistake.